To find which granular OAuth scope goes with a given Zoom API endpoint, such as `scheduler:read:analytics` for "Report analytics", a developer can consult a lookup file that maps endpoints to scope strings. Its content comes from Zoom's developer documentation at `developers.zoom.us/docs/integrations/oauth-scopes-granular/`. That lookup ships with the OAuth skill of the Zoom plugin for Claude, found under `partner-built/zoom-plugin` in Anthropic's `knowledge-work-plugins` repository on GitHub, and is named `granular-scopes.md`.